When Claude answers questions about a set of documents, two tasks come up: showing where each answer came from, and passing along only those documents that match the user's question. Claude Academy gives each task a lesson of its own, with tracing answers taught first and document selection second. Both lessons belong to the course "Give Claude the right context", in the module called "Answers that point to their sources".